**When key 2 means No on a permission card**

Pressing 2 on a Claude Code permission card in VS Code gives the answer No on cards that have been reduced to two choices, Yes and No. This reduction arrived in version 2.1.331 on November 23, 2026, and it applies to cards that would otherwise have offered an allow rule. The setting that brings it into effect is `allowManagedPermissionRulesOnly`.